A sponsorship manager for an online trade fair keeps her paying companies in a spreadsheet and asks a contractor to sync it with the event, including the sponsorship levels on offer. The Exhibitors tag of the Zoom Events API handles both needs. The partner-built Zoom plugin in Anthropic's knowledge-work-plugins repository lists its six operations:

```
GET    /zoom_events/events/{eventId}/exhibitors                getExhibitors
POST   /zoom_events/events/{eventId}/exhibitors                createExhibitor
GET    /zoom_events/events/{eventId}/exhibitors/{exhibitorId}  getExhibitorInfo
PATCH  /zoom_events/events/{eventId}/exhibitors/{exhibitorId}  updateExhibitor
DELETE /zoom_events/events/{eventId}/exhibitors/{exhibitorId}  deleteExhibitor
GET    /zoom_events/events/{eventId}/sponsor_tiers             ListSponsorTiers
```

The contractor lists and creates exhibitors on the shorter path, then reads, updates or deletes a single one by adding its `{exhibitorId}`. Sponsor tiers have no tag of their own. They are listed under Exhibitors through a GET request to `sponsor_tiers`, and that is the tag's only sponsor tier operation.